**Somebody told me Cowork is really Claude Code underneath. Does that mean our admin console settings for Claude Code flow into it?**

Cowork, the tab for agentic work in the Claude Desktop app, does run its sessions on Claude Code, but server-managed settings from the claude.ai admin console are deliberately not delivered to it. One piece can still have an effect: claude.ai itself can take the `availableModels` model allowlist from those settings and apply it to Cowork. Whether that happens depends on your plan. Team plans get a non-empty list applied, while claude.ai stopped applying it to Cowork on Enterprise plans on November 30, 2026.